A university lab opens a new workspace in its Anthropic organization each semester and retires the last one. Felix, the lab's developer, wants his rollover script to attach the new workspace to their monitoring endpoint and detach the old one.

The Anthropic TypeScript SDK does this on the `workspaces` resource of a telemetry destination, the entry that represents the endpoint:

```ts
await client.organization.telemetryDestinations.workspaces.add(workspaceID, { ...params });
await client.organization.telemetryDestinations.workspaces.remove(workspaceID, { ...params });
```

`add` sends POST /v1/organizations/telemetry_destinations/{destination_id}/workspaces/{workspace_id} and returns a `TelemetryDestinationWorkspace`. `remove` sends DELETE on the same path and returns a `DeletedTelemetryDestinationWorkspace`. Felix must pass the workspace ID, not the destination ID, as the first argument to both methods of the SDK client `client`, although the destination ID comes first in the path.